Only the accounts a user has authorised are visible to Claude when it works with Pine Labs payments data through the Claude marketplace plugin. The user grants that access by signing in with Pine Labs credentials, and the authorisation method is OAuth. This is how access works, according to its listing, for Pine Labs Payments Assistant.